Free, Pro, Max and Ultra are the preferred plans for the Claude account used to test sign-up from your connector, part of the signing in with Claude beta. On Team or Enterprise, the test might be blocked or might add the connector for the entire organization. The account must be able to add connectors, its email address must not match an existing account in your product (so that a new account gets created), and the browser must be logged out of your product.